A freelance developer named Tomás has a Zoom calendar path, `/calendars/colors`, but no idea which address goes in front of it. He would also like the machine-readable description of the whole API so he can compare his code against it.

Both answers are in the Calendar reference of the Zoom plugin for Claude, kept in the anthropics/knowledge-work-plugins repository. According to that reference, the base URL of the Zoom Calendar API, the prefix for every endpoint path, is `https://api.zoom.us/v2`. Joining it with his path gives Tomás the full request:

```
GET https://api.zoom.us/v2/calendars/colors
```

The reference names the canonical OpenAPI JSON as https://developers.zoom.us/api-hub/calendar/methods/endpoints.json. That is the official Zoom API Hub document which the plugin's endpoint inventory mirrors, so it is the one Tomás checks his paths against.